Outbound connection, TLS session and OAuth are the names of the three layers that protect a request through a Claude Enterprise MCP tunnel. The outbound connection is TLS from the tunnel client, authenticated with a connect token, and it stops clients that lack a valid token from receiving the tunnel's requests. The TLS session encrypts traffic from Anthropic to your proxy, so networks and systems in between can't read or change MCP payloads. OAuth is sign-in on each MCP server, and it blocks unauthorized use of MCP tools by traffic that has reached the server.